"PR Steward is on but not watching any repositories yet." is a setup message on the **Claude Ship** page, https://claude.ai/admin-settings/claude-ship. It says that PR Steward, the Claude Code feature that watches GitHub pull requests, is switched on but has no repository to work in so far. The next step is to turn on PR Steward for a repository.